**Q: Where does Anthropic's small-business plugin keep the rules for deciding which account a vendor bill goes to?**

They are in a reference file named `coding_rules.md`, part of the ap-processor skill in the small-business plugin. The plugin is published in the GitHub repository anthropics/knowledge-work-plugins, and the file's path is `small-business/skills/ap-processor/reference/coding_rules.md`. "Coding" here is the bookkeeping sense of the word: assigning each vendor bill to the right account, class and job. The file covers the order of evidence to use, a confidence threshold for automatic coding, how to split a bill across jobs, categories that routinely go wrong, recurring bills, and a worked example. The plugin states that it does not provide financial, tax, legal or HR advice and that you should review its outputs before use.